"Add a popover menu using modern web APIs" is an example of an ordinary feature request that leads to a guide lookup ahead of coding. On receiving such a request, the agent gets the latest best-practice guide, found and retrieved for it, and only then writes code. The lookup is performed by the skill in Modern Web Guidance, a plugin in the Claude marketplace.